**Q: The founders of Nevis, the wealth management AI platform built with Claude, came out of Revolut, right?**

Yes. Mark Swan (CEO), Philipp Burda (CPO) and Ivan Chalov (COO) were all executives at Revolut before starting Nevis. Burda led AI initiatives there, and he saw the potential of large language models to automate middle- and back-office operations in financial services. According to Anthropic's case study on the company, the three left to build Nevis around one belief: AI will transform the part of financial services that carries the heaviest administrative burden and has the greatest upside potential for automation. Nevis now helps financial advisors automate their administrative tasks.